Anthropic's plugin-structure skill, found in the plugin-dev plugin of the claude-plugins-official repository, lists four maintenance practices for Claude Code plugins. The version in `plugin.json`, the plugin's manifest, gets updated for releases. Old components are deprecated gracefully, meaning they are clearly marked before they are removed. Breaking changes that affect existing users are documented. After any change, the author tests thoroughly to verify that all components still work. The manifest field to update is `version`:

```json
{
  "name": "plugin-name",
  "version": "1.0.0"
}
```